Lena keeps six terminal tabs open and relies on each tab's status indicator to know when Claude Code has finished. One tab said done, so she switched over to review the result, only to find a test suite still running in the background and the session waiting on it.

The status comes from Claude Code's Program Status Protocol reports, also identified as OSC 7501. Version 2.1.326, dated November 16, 2026, improved these reports in two ways. Background commands, monitors and MCP tasks became listed in them, and a session waiting on any of those began to show as working instead of done.

With that version, Lena's session reports working while it waits for a test suite run as a background command. To find out whether her installation is 2.1.326, she runs:

```bash
claude --version
```